Section 9.2 of the clinical trial protocol template in the anthropics/healthcare clinical-trial-protocol skill says a protocol must state the anticipated impact on study power of dropout rates, withdrawal, cross-over to other study arms and missing data, among similar factors. It must also give the method for adjusting the sample size calculations for planned interim analyses, if the trial has any, and it points to Section 9.4.6, Planned Interim Analyses, for that topic.